The `cease-desist` skill of the ip-legal plugin (Anthropic's claude-for-legal repository) extends its pre-delivery gate when the user is a non-lawyer. It asks whether an attorney has reviewed the letter and, if not, offers a one-page brief covering parties, rights asserted, infringing conduct, demand, posture, flagged risks, what could go wrong and specific questions. To find a lawyer, it points to the professional regulator's referral service: the state bar in the US, SRA/Bar Standards Board in England & Wales, and the Law Society in Scotland, NI, Ireland, Canada and Australia. It also names the referral rosters of the ABA IP section, state IP associations and CIPA/ITMA (UK).